**Reference card: the five overridable fields of a Claude Managed Agents session**

When a session is created in Claude Managed Agents (beta), an `agent` object with `type: "agent_with_overrides"` names the agent by `id`, optionally names a `version` (the latest is used when it is absent), and may carry any of five fields. Each field has three possible states. Left out, it is inherited from the referenced agent version. Given a value, it replaces the agent's value entirely. Set to `null`, or to an empty array for a list field, it is cleared for the session, subject to the limits below.

| Field | Can it be cleared? | What blocks clearing |
| --- | --- | --- |
| `system` | Always | Nothing |
| `skills` | Always | Nothing |
| `model` | Never | `null` returns 400 `agent_model_required` |
| `tools` | Conditionally | 400 while effective `skills` is non-empty |
| `mcp_servers` | Conditionally | 400 while effective `tools` holds an `mcp_toolset` that references one of the agent's servers |

"Effective" means the value that the session ends up with, whether inherited or overridden.

Every limit has a reason. A session cannot run without a model. Skills depend on the `read` tool, so the tool list can't be emptied beneath them; with no skills in effect, either `null` or `[]` clears `tools`. An `mcp_toolset` entry refers to an MCP server, so dropping the servers takes a `tools` override in the same request that removes those entries.

Spelling varies by SDK. Ruby writes `system_`. Java and PHP write `mcpServers`, C# writes `McpServers`, and Go writes `MCPServers`. C# and Go capitalize the remaining names: `Model`, `System`, `Tools`, `Skills`, `ID` and `Version`.